When one Claude model declines a question such as "How do I prevent buffer overflows in C?", the question is not necessarily a dead end. Sending it to another Claude model usually produces an answer, though not in every case. Your code spots the situation by reading the `stop_reason` field of the Claude API response, which holds `"refusal"` for a declined request. Both halves, the marker on the declined response and the move to a second model, belong to the Claude Platform feature called refusals and fallback.